An `oid` match (or a match on `azp` or `appid`) is what lets an Anthropic federation rule single out one Azure workload. The app registration that represents the Claude API audience in Microsoft Entra is available to the whole tenant, so any identity there can request a token for it. Under Workload Identity Federation, a rule that omits such a match authorizes every managed identity and service principal in the tenant. The same happens when the rule uses a wildcard or a partial GUID in `subject_prefix`.